Priya leads a backend team that keeps a spreadsheet of who must sign off on which folders. Reviewers forget to update it, and authors keep asking in chat whether their pull request is ready to merge.

Claude Approvals replaces the spreadsheet. It is a check on GitHub pull requests that reports who still has to approve, and it is in public beta for Team and Enterprise plans as part of Claude Ship. The check follows a policy, a file kept in the repository at `.claude/approvals.yml`. That file can set how many people have to approve a change to a given path and where Claude may approve.

One teammate assumed the feature controlled the permission prompts that appear during a Claude Code session. It does not. Those prompts are configured separately through Claude Code permissions, while Claude Approvals deals with pull requests on GitHub.